A thesis advisor opens the files of a student's automated run and wants the history of the one lemma still unproved: its wordings, why it is believed, and what was tried. In `/math-proof:siege` (math-proof plugin), that lemma is the missing statement, tracked from round ESC_ROUND on. The judge enters it in the ledger as an OPEN line with locator roundN_plan, N being the round's number, when first stated and whenever its wording changes. The replaced wording's OPEN line is then retracted. This lets later rounds and queries refer to it. Under "Why it should hold", the judge writes its own sketch in at most fifteen lines. Under "Tried so far", each query already spent gets a line with locator, approach and yield, and identical copies of one task share a line.